A newspaper's print-layout team has a Claude agent that checks a whole edition for errors, which is slow. Editors want to ask it quick questions while the check runs. The team's developer assumed that the SDK helper which executes tools automatically could handle this.

The fitting feature is async tools, on a model that supports them. The Claude SDK's tool runner does not support async tools, so the developer writes a loop that calls the Messages API directly, as Anthropic's async tool loop tutorial does. That loop has four jobs:

1. Run the slow tool in the background, answering its call with a `tool_result` whose `status` is `"running"`.
2. Answer wait calls, which are Claude's calls to the `wait` tool.
3. Send late results, the final results of calls that were still running earlier.
4. End each call that the loop stops.